Retry with a narrower prompt, or tell the user: these are the two options put to Claude when safeguards have stopped a subagent. Claude is no longer told to take over the task and do the work itself. The revised instruction is part of the changes in version 2.1.319 of Claude Code, Anthropic's agentic coding tool.